Lowering a Messages API request's top-level `max_tokens` will not shorten the guidance that an advisor model returns through the Claude API's beta advisor tool, because that limit governs executor output only. Often the guidance is modest anyway: a typical consultation runs 400 to 700 tokens of text and 1,400 to 1,800 tokens with thinking included, while the cheaper executor model generates the whole final answer, which is why the pattern saves money. Developers who want a direct ceiling on the advisor put `max_tokens` inside the advisor tool definition in `tools`.